# How to add a `/triage` command that asks a model for a label

This procedure gives a Claude Code mod, written in JavaScript, a slash command that classifies text with `$.model.complete`, the mods API method for sending one standalone prompt.

**1. Register the command** in a `session.start` hook.

```javascript
on('session.start', async ($, e, next) => {
  await $.command.register({ name: 'triage', description: 'Label a report' })
  return next(e)
})
```

**2. Handle it** in a `command.run` hook whose matcher is `{ command: 'triage' }`.

```javascript
on('command.run', { command: 'triage' }, async ($, e) => {
  const r = await $.model.complete({
    model: 'haiku',
    system: 'Reply with one word: bug, feature, or question.',
    prompt: e.args,
    maxTokens: 20,
    timeoutMs: 15000,
  })
  return { text: 'Label: ' + (r.isAnswered ? r.text.trim() : 'unknown') }
})
```

**3. Know what each option does.** You pass `model` and `prompt`, and `prompt` is sent as the user message. Here it is `e.args`, the text typed after the command name. The optional `system` value becomes the system prompt and is the place for instructions such as a role or an output format. A one-word reply needs few tokens, hence `maxTokens: 20`, and `timeoutMs: 15000` abandons the call after 15 seconds. Further options exist, `effort` among them.

**4. Try it.** Running `/triage the export button does nothing` sends that text to the model and prints the answer, for example `Label: bug`. If no answer arrives, the output is `Label: unknown`, because the hook tests `r.isAnswered` before it touches `r.text`, a field that exists only when the model answered.

Each run uses the session's credentials, so the person running the command pays through their plan, API key, or cloud provider.